Pricing for server-side fallback, the Claude API beta that retries a safety classifier refusal on another model, is set out attempt by attempt. An attempt is one run of the request on one model, so a request that fell back has more than one, and the response reports how they were billed. Every attempt uses the request's `service_tier`. Prompt caches belong to a single model, which means a fallback model does not read the cache that the first model used.